**When a Managed Agents custom tool runs without confirmation**

One kind of custom tool call in Claude Managed Agents needs only a single reply from the Python client. The client executes the tool given by `event.name` with the arguments in `event.input`, then sends a `user.custom_tool_result` through `client.beta.sessions.events.send`, setting `custom_tool_use_id` to `event.id`. It sends no `user.tool_confirmation`. This path applies when the `agent.custom_tool_use` event has `evaluated_permission` equal to `"allow"`.